**Usage notes in the Zoom plugin's Events API reference**

The Zoom Events API reference in the partner-built Zoom plugin (Anthropic's `knowledge-work-plugins` repository) states how it should be used. It says that scope names are defined per operation and frequently use granular names, so the exact scopes should be checked on the Zoom API Hub operation page before implementation. The file itself serves endpoint discovery and inventory. The `../examples/` folder is for orchestration patterns and is not to be treated as the canonical source of path names.